Nobody at a commercial-bakery software firm has a Microsoft Foundry key, but the Azure administrator has created a service principal for the order-planning agents. The developer asks whether the self-hosted Claude Managed Agents server can use it.

It can, through Microsoft Entra ID. With `inference.provider` set to `foundry`, leave `ANTHROPIC_FOUNDRY_API_KEY` unset, and the server gets a token for one of three kinds of identity: a service principal, a workload identity on Azure Kubernetes Service, or a managed identity. For a service principal, set these variables in the server's environment:

* `AZURE_TENANT_ID`
* `AZURE_CLIENT_ID`
* `AZURE_CLIENT_SECRET`

Whichever identity is used needs an Azure role on the Foundry resource that allows calls to its model deployments. The firm's Docker Compose install passes each variable to the server. The Kubernetes server chart passes no Azure variables, so workload identity is the route there.